Stored Claude data that is encrypted with an organization's own key stays available to Anthropic only while that key stays usable. Deletion of the key leaves Anthropic unable to recover what the key protected. Turning the key off has a timed effect: within about an hour of the key being disabled, Anthropic loses the ability to decrypt the protected data. Both outcomes apply to customer-managed encryption keys (CMEK), which the customer holds in its own cloud key service.